**Writing a reconciliation test: Safety Case file versus API response. Which equality asserts will fail?**

Expect several values to differ between a Safety Case file (written by Anthropic to your cloud bucket) and Claude Platform's Safety Cases API (beta):

* **`status.reason`:** the API always supplies one for a closed Safety Case, while a file can hold `null`.
* **Precision:** API times have fractions of a second, such as `2026-11-23T18:42:07.106255Z`. File times are whole seconds.
* **`created_at`:** the file's value can be slightly earlier.
* **`updated_at`:** in the file, it changes only when Anthropic writes the file. In the API, it also changes when a Safety Notice, a message from Anthropic, names the Safety Case.

Match the two records by `id` and loosen those comparisons.